**When is it safe to lift the GKE maintenance exclusion after migrating sandboxes to `v1beta1`?**

Only after two tests pass on your self-hosted Claude Managed Agents deployment. A newly created session and an older session must each be able to run a command, and neither of the migration's version checks may still show `v1alpha1`. Until both hold, keep the exclusion.

If either session fails, the dispatcher's log is the place to look:

```bash
kubectl -n cma logs deployment/cma-dispatcher
```

There's an ordering detail if you're also in the middle of upgrading Managed Agents itself. Finish starting the new release before you test. That includes running the upgrade's `helm upgrade` for any sandbox chart that you neither switched nor reinstalled during the migration.